The Levels connector for Claude lists four creation tools and four deletion tools in the Claude marketplace. The creation tools are `create_custom_food`, `create_food_log`, `create_log` and `create_recipe`. The deletion tools are `delete_check_in_answer`, `delete_log`, `delete_manual_lab_results` and `delete_saved_food`. The connector brings a user's data from Levels, a service linking a continuous glucose monitor, food logs and lab results, into Claude and lets the user log from the chat.